A container around a local Model Context Protocol (MCP) server removes the access that the process would otherwise get by default: your environment, your files and your keychain. The common attacks rely on exactly that access, so taking it away is valuable. A container is still not an impenetrable boundary, and it should not be described or trusted as one. For an MCP server on your own machine, its benefit is the removal of those defaults rather than a guarantee against every attack.